Ingrid, a data analyst, branches one agent conversation three ways to compare forecasting methods. In her session list the three copies are hard to tell apart, since each name simply ends in `(fork)`.

That ending is the default behavior of `forkSession()` in the TypeScript Agent SDK, the function that copies a session's transcript into a new session. When `options.title` is omitted, the SDK derives a title from the original session and follows it with `(fork)`. Supplying `options.title`, a string, sets the fork's title at the moment it is created.

```typescript
import { forkSession } from "@anthropic-ai/claude-agent-sdk";

async function compare(sessionId: string) {
  for (const method of ["moving average", "seasonal", "regression"]) {
    await forkSession(sessionId, { title: `Forecast: ${method}` });
  }
}
```

Ingrid now gets three differently named sessions, and the original session stays unchanged. For copies she has already made, `renameSession()` gives an existing session a new title.